**"No network from jobs" in Binder Gauntlet's cluster guide**

"No network from jobs" is a security point in the cluster guide of Binder Gauntlet (anthropics/life-sciences). Because the tools' weights are baked into the container image and the inputs sit on the work volume, no design step makes an outbound call. That is a property of the tools. Where the cluster's network plugin enforces Kubernetes NetworkPolicy, adding a default-deny egress policy to the namespace turns the property into a guarantee.